"What modifiers are required for billing wheelchair accessories in Texas?" is the kind of question a biller asks when trying to get a claim right and keep it from being denied. Clean Medicare Part B claims depend on the correct CPT/HCPCS codes, ICD-10 diagnosis codes, modifiers and supporting documentation, and billing articles spell these out. Coders and billers can have Claude find those articles by using the CMS Coverage connector, whose scope is Part B alone.